`System.Drawing.Bitmap` and `System.Windows.Media.Imaging.BitmapSource` are the two video frame types that the Zoom plugin's guide (in Anthropic's knowledge-work-plugins repository) assigns to Zoom Video SDK apps on Windows. WinForms uses `System.Drawing.Bitmap` and displays it through `PictureBox.Image`. WPF uses `System.Windows.Media.Imaging.BitmapSource` and displays it through `Image.Source`. Because of that difference, the guide lists one extra step for WPF, a Bitmap → BitmapSource conversion, and lists no extra step for WinForms.